According to its README, Anthropic's Claude for Financial Advisors plugin has been tested with nine partners: BlackRock, Charles Schwab, Addepar, Envestnet, iCapital, Orion, Wealthbox, Wealth.com and Zocks. The plugin bundles advisor skills and connectors into one install, and advisors choose which of these partners to connect while going through the guided setup.